Noor, a QA lead at a medical-device software shop, reads her agent's raw output and spots the same overflow listed twice, plus one entry that falls apart when she opens the file. She wonders whether the search step is broken.

In the Claude Cookbook's vulnerability detection pipeline (Claude Agent SDK, Python, `claude-opus-4-7`), output like that is expected. The find agent, which reads source code looking for memory-safety bugs, is tuned for recall, meaning it favors catching as many real bugs as possible. Its results usually contain duplicates, where one root cause is reached from two paths, and occasionally a finding that doesn't hold up.

The pipeline filters this with a separate triage step: a fresh `query()` call that re-reads the code, checks each finding against the actual lines and collapses duplicates by root cause. Noor should treat the find output as raw material and pass it through triage before the report stage.